The create-cowork-plugin skill for Claude Cowork, published by Anthropic, summarizes where each plugin component lives and what format it takes:

| Component | Location | Format |
| --- | --- | --- |
| Skills | `skills/*/SKILL.md` | Markdown + YAML frontmatter |
| MCP Servers | `.mcp.json` | JSON |
| Agents | `agents/*.md` | Markdown + YAML frontmatter |
| Hooks | `hooks/hooks.json` | JSON |
| Commands (legacy) | `commands/*.md` | Markdown + YAML frontmatter |

Detailed schemas for every type are kept in the skill's `references/component-schemas.md`.